At a university lab, an administrator named Fatima manages everything through Google Cloud and signs in with `gcloud`. A researcher asks her what threads exist inside one of the lab's Claude Managed Agents sessions.

The beta List Session Threads endpoint is available on Google Cloud (Anthropic managed) under `claude.googleapis.com`. The URL contains the project, the `global` location and the workspace ID, followed by `/invoke` and the usual path `/v1/sessions/$SESSION_ID/threads`. The bearer token comes from `gcloud auth application-default print-access-token`:

```bash
curl https://claude.googleapis.com/v1/projects/$ANTHROPIC_GOOGLE_CLOUD_PROJECT/locations/global/workspaces/$ANTHROPIC_GOOGLE_CLOUD_WORKSPACE_ID/invoke/v1/sessions/$SESSION_ID/threads \
    -H 'anthropic-version: 2026-10-21' \
    -H 'anthropic-beta: managed-agents-2026-04-01' \
    -H "Authorization: Bearer $(gcloud auth application-default print-access-token)"
```

Fatima fills in the project, workspace and session variables before running it. The request also sends `anthropic-version: 2026-10-21` and `anthropic-beta: managed-agents-2026-04-01`.